Priya maintains a payments service and keeps a text file of "how to test our code" instructions. She pastes it in whenever she hands Claude a testing job, and again whenever she runs several Claude sessions side by side. The two copies have drifted apart.

Claude Code lets her write the role once as a subagent definition, such as a test-runner, and use it in two ways: as a delegated subagent that returns results to its caller, and as a teammate in an agent team, where a lead session coordinates independent Claude Code instances. The definition can come from the project, user, managed, or plugin subagent scope. Referencing it works in both display modes, in-process and split-pane.

Agent teams are experimental and disabled by default, so Priya first sets `CLAUDE_CODE_EXPERIMENTAL_AGENT_TEAMS=1` in `settings.json` or her environment.